The maker of a crossword-clue generator on Claude Opus 5 never asked for reasoning, yet the model deliberates anyway. She tries switching it off while keeping the highest intensity setting and gets a 400 error.

On Claude Opus 5, thinking is on by default. Leaving out the `thinking` parameter is equivalent to sending adaptive thinking:

```
thinking: {type: "adaptive"}
```

Turning it off takes this setting:

```
thinking: {type: "disabled"}
```

That is accepted only when effort is `high` or lower. The effort ladder on Claude Opus 5 runs all the way through `max`, but combining disabled thinking with `xhigh` or `max` returns a 400. She can lower effort to `high` or below, or leave thinking on at the top levels. Either way, Claude Opus 5 never returns raw thinking tokens, so the app can't show solvers the unprocessed reasoning.